**Removing a closed branch's server for good**

A bookstore chain shuts one branch, and its developer deletes that branch's route from the settings of the company's Claude Enterprise MCP tunnel, installed with Helm on Kubernetes. His shell history offers a short upgrade command ending in `--reuse-values`.

That flag is the wrong choice, because with `--reuse-values` Helm can keep a route that was deleted. The upgrade should receive the complete `values.yaml`, together with the chart version and digest recorded for the install:

```bash
helm upgrade mcp-tunnel \
  oci://us-docker.pkg.dev/anthropic-public-registry/charts/tunnel:<chart-version>@<chart-digest> \
  -n mcp-tunnel \
  -f values.yaml
```

He replaces the two placeholders with his recorded values. The name `mcp-tunnel` is the default; an install with another install name uses that name in its place. The upgrade is followed by `kubectl -n mcp-tunnel rollout status deployment/mcp-tunnel` and a look at the pods.